**`slack_channel_set_up_settings_refused` replaces the restricted pool code**

`slack_channel_set_up_settings_refused` is the `error_code` that takes the place of `runner_pool_restricted` in one situation. A restricted pool is a self-hosted runner pool that only some members may use, and the Claude Tag API (beta, Claude Enterprise organizations only) refuses requests that put a Slack channel on one. When the refused request also set the channel up, the response carries the setup code instead of the pool code.